# Design note: keeping administrative access continuous in Claude for Government

The tenant administrator list in Claude for Government determines who can use the tenant admin portal. An agency planning for staff turnover should know which gaps the product closes and which it leaves to the agency.

## What the product prevents

The list cannot be emptied by removal. Claude for Government refuses to remove the last remaining tenant administrator, so that the tenant never loses all administrative access that way. A second rule starts to apply after single sign-on is connected: the last tenant administrator with an address at a verified domain cannot be removed either.

## What the product does not prevent

A list with one name on it still depends on one person. If that sole administrator leaves the agency or loses access to their account, the agency has to contact Anthropic to get a new tenant administrator appointed. A second administrator on the list avoids that dependency.

Admin API keys outlast the administrator they are tied to. Taking someone off the list has no effect on a key that they created or were given; the key remains usable until it is revoked. Key revocation therefore belongs in the agency's handover procedure as a step of its own.

## Messages to watch for

Anthropic uses email to tell administrators about service incidents and product updates. Incoming administrators can recognize these messages by the sender name **Claude for Government** and by the sending address, which is the same one that delivers emailed sign-in links.